**Async calls that cross a `compaction` block**

An async call on the Claude Messages API is still running at a `compaction` block when its latest earlier result has `status: "running"`. Such a call keeps accepting later results in the normal way, and it makes no difference whether the block contains a summary. The condition is that your application retains the messages preceding the block. Token counting reflects this: a count covers any call that Claude still receives after a compaction summary, plus the text that the API adds to results.